**Four mistaken beliefs about editing Claude Enterprise groups by API**

*"A write scope lets me edit every group."* An Enterprise Admin API key with `write:rbac_groups` can modify only groups whose `source_type` is `direct`, meaning they were created in claude.ai organization settings or through the Admin API. Groups marked `scim` come from the identity provider and are read-only through the API.

*"At least I can take someone out of a SCIM group."* Removal is blocked just as adding is. The identity provider manages that membership, and both requests return 400.

*"The update endpoint edits the whole group object."* A group object shows fields such as `role_ids`, but `POST /v1/organizations/rbac_groups/{rbac_group_id}` changes `name` and nothing more. Roles cannot be attached with it, and membership has separate endpoints under `/members`. A rename of a `scim` group is also refused with 400.

*"I only find out the group type when a write fails."* One read answers the question in advance. `GET /v1/organizations/rbac_groups/{rbac_group_id}` takes the `rbac_group_`-prefixed ID, requires `read:rbac_groups`, and returns `source_type`. With the Anthropic Python SDK, a guarded rename looks like this:

```python
client = anthropic.Anthropic()
group_id = "rbac_group_01UvWxYzAbCdEfGhIjKlMn"

group = client.beta.organization.rbac_groups.retrieve(group_id)

if group.source_type == "scim":
    print(f"{group.name} is owned by the identity provider")
else:
    group = client.beta.organization.rbac_groups.update(
        group_id, name="Platform Engineering"
    )
    print(f"name: {group.name}")
```

These group endpoints exist for Claude Enterprise (claude.ai) organizations only and are not available to Claude Console organizations.